**The customize skill in the legal-clinic plugin**

Anthropic's GitHub repository anthropics/claude-for-legal contains a plugin called legal-clinic, written for law school clinics, where students supervised by clinical professors provide free legal services. The plugin keeps its settings in a clinic profile, which is first built through a setup conversation called the cold-start interview. The customize skill, invoked as `/legal-clinic:customize`, exists for later adjustments. It lets a user alter a single part of that profile without repeating the full interview and without editing YAML by hand. The professor is the usual user, though a student sometimes runs it.

The skill's description lists the requests it is meant for: "change my [thing]", "new semester", "add a practice area", "update my config" and "customize". Its argument is either the name of a profile section or a description of the change the user wants.

Claude is instructed to work through five steps. It reads the config, shows a grouped map of the profile with a one-line summary of each current value, asks what the user wants to change, makes the change, and closes. The fourth step has its own sequence: display the current value, ask for the new one, explain what changes downstream, confirm, and write the result to the config.

The config is stored at `~/.claude/plugins/config/claude-for-legal/legal-clinic/CLAUDE.md`. When that file is missing or still holds `[PLACEHOLDER]` values, the skill has Claude redirect the user with this message:

> You haven't run setup yet. Run `/legal-clinic:cold-start-interview` first — customize is for adjusting a profile you already have.